**Q: Someone on my team mentioned an Anthropic article about getting Claude Code to check its own work. What was it about?**

That's probably "Building verification loops in Claude Code with skills," written by Delba de Oliveira and dated July 22, 2026. It explained how to take the manual checks developers already do after Claude implements something and turn them into skills, which are markdown instruction files Claude Code can use. The goal was for Claude to close its own feedback loop, checking and fixing its work, while the developer works on something else. The article also covered common types of verification loops and what Anthropic uses internally.